TTFT, time to first visible output, time to finish and OTPS form the set of measures that show where a wait originates in an application calling the Claude API. TTFT (time to first token) marks when the response starts. Time to first visible output marks when usable text or a tool call arrives. Time to finish, also called TTLT, marks completion. OTPS (output speed in tokens per second) is the rate between the first and last token. All four support a judgment made per completed task, on the wait that the application's users actually feel.